The no-match refusal in Claude for Government, which turns away a person whom no routing rule covers, applies only to people who don't have an account yet. An existing person who stops matching every rule keeps their current organization and can still sign in. This holds, for example, after a tenant administrator removes the only rule that covered them.